Program or project trackers, standing dashboards and reference pages last as long as the initiative behind them, such as a project or a product launch. People return to them repeatedly, even if the only regular visitor is the person who asked for them. They display when their data was last refreshed, drawing it live through Claude Data or through a routine that Claude runs on a schedule, and a named owner or routine maintains them. Kevin Martin's December 16, 2026 article says the Claude Code team calls these living artifacts.